**Checking whether claims were signed away**

Four questions test, at baseline, a defense that an agreement already released the claims. Is the release agreement valid? Does it reach the claims at issue? Was it supported by consideration, which is generally required? Did a party with authority execute it? These make up the release template among the affirmative defenses in the claim-chart skill of Anthropic's claude-for-legal repository, and the governing pattern instruction or statute controls where it differs.